**Denied calls in Claude Code `-p` runs**

A call that would normally bring up a permission prompt gets denied in Claude Code when three conditions hold: the session is a `-p` run, it has no permission host, and it isn't in `dontAsk` mode. The denial is avoided only if something approves the call. One such approver is a hook on the event that fires just as Claude Code is about to ask the user for permission, which is named `PermissionRequest`.